Gestures, keystrokes, capture and device state are among the areas of mobile automation that an AI agent can handle on an Android device using nine ready-made tools. They are Click, Snapshot, LongClick, Swipe, Type, Drag, Press, Notification and Wait. All nine belong to Android-MCP, an open-source MCP server whose Claude marketplace listing describes them as pre-built tools.